Looking up a NAICS category or a PSC category from Claude is handled by Search_Naics_Categories and Search_Psc_Categories respectively. Alongside them, Search_Government_Related_News_Articles searches government-related news, Search_Government_Files searches government files, Search_Contacts searches contacts and Search_Vendors searches vendors. These six tools are supplied by GovTribe, whose Claude marketplace listing presents it as a way to search government contracts, awards and vendors directly from Claude.